**Q: Total newcomer here. What can my app actually get out of Zoom RTMS, and from which kinds of Zoom calls?**

Zoom Realtime Media Streams (RTMS) gives an app real-time access to five kinds of live data: audio, video, transcript, chat, and screen share. According to the `zoom-rtms` skill in the partner-built Zoom plugin for Claude, that data can come from four Zoom products, namely meetings, webinars, Video SDK sessions, and Zoom Contact Center Voice. The skill describes RTMS as a data pipeline, so your app receives this media live, while the meeting, webinar, or session is happening.